**Q: Blast Radius just stopped a command. Which keys answer it?**

Press `1` for Proceed, which runs the command, or `2` for Cancel, which refuses it. Those are the two choices in the pane that Blast Radius, a Claude Code mod, opens when it holds a risky shell command. You can also click a button, or Tab to it and press Enter.

One condition applies in narrow terminals, where the mod draws its report in the band above the prompt instead of a side pane. There, `1` or `2` works only while the input is empty, so clear anything you have typed before pressing either key.